**Which field in the error response names the offending tag? I see `tag_value_not_on_list` but nothing pointing at a key.**

None does. In the Claude Admin API for project tags (beta), the errors that carry an `error_code` describe the kind of problem without saying which tag caused it. To isolate the tag, split the request and send the tags one at a time until one fails.

Those single-tag requests are real writes. Each one that the API accepts takes effect, so the project can end up with only some of the tags. Say you're setting three tags and the second one is the problem: the first is already on the project by the time you find it. Once you fix the failing tag, send it and any tags that you hadn't sent yet.